Claude for Manufacturing is a Claude plugin for Team and Enterprise plans, and Anthropic illustrates it with the job of an estimator. In Anthropic's example, the estimator has Claude read a customer's request, compare costs on similar jobs, and draft the quote. Quotes are one of three document types the plugin drafts, along with quality reports and supplier requests.